**Q: Our merchandising lead is curious about the back-office agent in the Claude commerce repo. My understanding is that it can suggest price changes and promotions, but those go through an approval step first. Correct?**

Correct. The merchant agent in anthropics/commerce-agents prices and promotes, and every write it makes is a staged change that the host's approval surface applies. Beyond pricing, it explains performance, maintains listings, acts on inventory and order alerts, and drafts campaigns. Its five flows are the skills in `merchant-agent/skills/`. To connect it to your business, a deployment implements `MerchantBackend`, found in `merchant-agent/core/merchant_agent/backend.py`, over its analytics, catalog, inventory, pricing and campaign systems.